Two different structure prediction programs place a graduate student's designed protein on its target in the same position, and his scrambled sequences all score badly. He asks his supervisor whether he can now write that the design binds.

According to the limits language of the binder-gauntlet skill in the anthropics/life-sciences repository, he cannot. Co-folding models, which predict a binder and its target together as a complex, share training data. Agreement between them is therefore correlated evidence. The controls have a narrower meaning too. Positive controls such as a known binder, and negative controls such as scrambles or an unrelated protein, show that the pipeline is not trivially fooled. They do not show that the designs bind. The skill tells Claude to state both limits in the validation dossier, and it lists affinity and kinetics among the things that must go to the lab regardless.